**Top-level read-only attributes of `anthropic_beta_vault_credential`**

The `anthropic_beta_vault_credential` data source in the Anthropic Terraform provider (public beta) reads a credential stored in a vault and exposes seven top-level read-only attributes. `id` is the credential's unique identifier, `display_name` is its human-readable name, and `metadata` holds arbitrary key-value metadata. `auth` contains the authentication configuration. `created_at` and `updated_at` are RFC 3339 timestamps. `archived_at` records when the credential was archived and is null if it has not been archived.

```
archived_at   (String)
auth          (Attributes)
created_at    (String)
display_name  (String)
id            (String)
metadata      (Map of String)
updated_at    (String)
```